**Q: What tone does the process-letter skill aim for, and does it disclose how bids get judged?**

A: The process-letter skill, in the Investment Banking plugin of Anthropic's anthropics/financial-services repository, notes that process letters set the tone for the entire deal, so they should be clear, professional and organized. On disclosure, the skill tells Claude: "Always include the evaluation criteria — buyers want to know how they'll be judged". Evaluation criteria describe how bids will be evaluated, and for the final bid or second round letter the skill lists them as price, certainty, speed and fit. Both points appear among the skill's important notes for sell-side M&A letters.